**I've used Square's point-of-sale system for years. If I add the Square plugin to Claude, my understanding is that I'd ask for things like financial reports in ordinary language. Do I have that right?**

You do, going by the Square plugin's Claude marketplace listing. It says users work through Claude's natural language interface, meaning requests are written in everyday words. The listing names three things users can do that way: handle point-of-sale operations, generate financial reports, and manage business operations. Generating a financial report is therefore one of the uses it states outright. The purpose the listing gives for all of this is, in its words, "streamlined commerce management."